**Q: I remember Claude Code saying "Remote Control is disabled by your organization's policy" whenever I started it offline, even though we were allowed to use it. Is that still a thing?**

That was the behavior before Claude Code v2.1.281. Those versions showed the "disabled" message for an additional state, in which Claude Code hadn't loaded your organization's policy on the machine, and starting offline was one way to get there. Later versions give that state its own text: "Couldn't verify your organization's policy for remote control". On an older install, then, the "disabled" wording could mean either a policy blocking Remote Control or a policy that was never loaded locally, while newer versions tell the two apart.